**How to set up a GitHub code review agent with Claude Managed Agents (Python)**

These steps use the Python SDK and the Claude Managed Agents beta (header `managed-agents-2026-04-01`). They assume an existing `client` and `environment`.

Step 1: create the agent and declare the GitHub MCP server. The definition records where the server lives but carries no authentication token. The `mcp_toolset` entry names the server through `mcp_server_name`.

```python
agent = client.beta.agents.create(
    name="Code Reviewer",
    model="claude-opus-5-6",
    system="You are a code review assistant with access to GitHub.",
    mcp_servers=[
        {
            "type": "url",
            "name": "github",
            "url": "https://api.githubcopilot.com/mcp/",
        },
    ],
    tools=[
        {
            "type": "agent_toolset_20260401",
            "configs": [
                {"name": "web_search", "enabled": False},
                {"name": "web_fetch", "enabled": False},
            ],
        },
        {"type": "mcp_toolset", "mcp_server_name": "github"},
    ],
)
```

Step 2: check the environment's networking. If the environment is `limited`, the MCP server's host has to appear in `allowed_hosts`; otherwise creating the session returns a 400 error. The alternative is to set `allow_mcp_servers` to `true` in the networking settings, which switches that check off.

Step 3: create the session and mount the repository through `resources`.

```python
session = client.beta.sessions.create(
    agent=agent.id,
    environment_id=environment.id,
    resources=[
        {
            "type": "github_repository",
            "url": "https://github.com/org/repo",
            "mount_path": "/workspace/repo",
            "authorization_token": "ghp_your_github_token",
        },
    ],
)
```

Of the resource's fields, just two are mandatory: `type`, whose value must be `"github_repository"`, and `url`. The `authorization_token` is optional. It is the GitHub token used for cloning the repository and pushing to it, and API responses never echo it back, so you will not see it when you inspect the session's resources.